A platform engineer at a logistics company runs a remote tool server behind a corporate proxy that cuts long-lived connections. When the server pauses to ask a user a question, the open connection drops. She wonders whether a two-way stream would fix it.

The Model Context Protocol (MCP) weighed that idea in SEP-2322, Multi Round-Trip Requests (created 2026-02-03, status Final), and rejected a bidirectional stream as the replacement for SSE streams. It would have complicated the wire protocol, for example by requiring HTTP/2 or HTTP/3. It would still have failed where long-lived connections are unsupported, and it did not address fault tolerance.

In the accepted design's ephemeral (stateless) workflow, her server answers with `"resultType": "input_required"` and `inputRequests`, and the client retries the call with `inputResponses`. SEP-2322 is a historical record, so the current MCP specification holds the authoritative requirements.